Workers first, sandboxes second: that is the order late in a database restore of self-hosted Claude Managed Agents. Bring back whichever workers you stopped, and make sure that you have copied what you need, because starting the sandboxes permanently erases `/workspace` for sessions created after the backup. A Docker Compose operator then returns to the first terminal and runs `docker compose up --build -d`. A Kubernetes operator goes to the top directory of the old release's archive and deploys the sandbox chart for each environment, adjusting the release name, namespace and values file:

```bash
helm upgrade cma kubernetes/chart --namespace cma -f cma-values.yaml --wait
```